Two operations stop the cron schedule of a scheduled deployment in Claude Managed Agents (beta), and only one can be undone. A temporary stop calls for pause, which unpause later reverses. When the agent's recurring job is finished for good and nobody will need to edit the deployment again, the operation is archive: it terminates the schedule and leaves the deployment unmodifiable. The Python SDK call takes the deployment ID:

```python
client.beta.deployments.archive(deployment.id)
```